**Support Reply: Three Errors on a Managed Agents Thread Stream**

Hello Tomasz,

You reported two 404s, one 400 and then a stream with no incremental text while reading a thread of a Claude Managed Agents session. Each has its own cause.

The first 404 came from the URL. You called `/v1/sessions/{sid}/threads/{tid}/events/stream`, which does not exist. The `/events/stream` suffix belongs to the session level only. These are the two valid forms:

```
GET /v1/sessions/{id}/events/stream
GET /v1/sessions/{sid}/threads/{tid}/stream
```

A mistyped session or thread ID gives the same 404, so compare those too.

Your second attempt used the right path but left out the managed-agents beta header. Thread endpoints are gated behind that beta, and a request without the header finds no such endpoint.

The 400 named `event_deltas`, the parameter that turns on live previews (assistant text sent in pieces during generation). You had listed an event type that it doesn't accept. Only `agent.message` and `agent.thinking` are allowed, and a request with more than 100 values is rejected in the same way.

After removing the parameter altogether, you expected previews to continue because your session-level stream had opted in. The opt-in does not carry over: `event_deltas[]` applies to one connection, and deltas go only to that connection while it is open. This holds equally for the session stream and for each thread stream. Add the parameter to the thread URL:

```
GET /v1/sessions/{sid}/threads/{tid}/stream?event_deltas%5B%5D=agent.message
```

The brackets are percent-encoded because a shell reads bare `[]` as a glob pattern. Quoting the URL also works.